After his team moved Claude Code to a different Amazon Bedrock region, site reliability engineer Noah noticed that the cache token counts never budged from zero. He reread his shell profile twice looking for a typo and found none.

The region may be the cause. Prompt caching for Claude Code may not be available in all Amazon Bedrock regions, and cache token counts that stay at zero are the signal to check. Noah should look up the supported models, regions, and limits for prompt caching in the Amazon Bedrock documentation: https://docs.aws.amazon.com/bedrock/latest/userguide/prompt-caching.html#prompt-caching-models

To see which region Claude Code actually resolved, he runs `/status` and compares the result with that list. He can also confirm that `DISABLE_PROMPT_CACHING=1`, the variable that turns prompt caching off, isn't set in his environment.